**Do I run schema migrations by hand before installing self-hosted Claude Managed Agents on Kubernetes? And how many server replicas do I get?**

Applying the database schema is the job of the `cma-server` Helm chart, one of the two charts in the release archive. Your part is to create the PostgreSQL role and database beforehand, since the database lives outside the charts.

The same chart runs two servers and places them behind a Kubernetes Service. They run in the namespace `cma-server`, which shares the chart's name. Sandbox pods are not part of this chart: the second chart, `cma-sandboxes`, runs them along with a dispatcher in the namespace `cma`.